**Autocomplete on `client.beta.sessions.threads` shows fewer methods than I expected. What can the SDK do with threads, and which HTTP call is behind `archive`?**

Thread management in Claude Managed Agents (beta) comes down to three methods. Threads are the per-subagent event streams of a multiagent session, and Python and TypeScript name the methods identically:

```
client.beta.sessions.threads.list
client.beta.sessions.threads.retrieve
client.beta.sessions.threads.archive
```

Go offers the same set as `client.Beta.Sessions.Threads.List`, `Get` and `Archive`. The archive method corresponds to the ArchiveThread operation:

```
POST /v1/sessions/{session_id}/threads/{thread_id}/archive
```

This is a different route from ArchiveSession, `POST /v1/sessions/{session_id}/archive`, which targets the session. Reading a thread's events happens one level down, through `client.beta.sessions.threads.events.list` and `client.beta.sessions.threads.events.stream`.